`claude -p` runs and Agent SDK runs have an ordering rule for remote Model Context Protocol (MCP) servers that use OAuth 2.0 over HTTP or SSE: sign in before you start the run, and do it on the same machine. Claude Code offers two ways to sign in, either `/mcp` in an interactive session or the login command in your shell. For a configured server named `sentry`:

```bash
claude mcp login sentry
```